**A valid Claude Code setting is underlined on claude.ai**

An Owner who types a documented setting value or hook event into Claude Code's server-managed settings, the configuration that Anthropic's servers deliver to an organization's clients, may find it underlined with the message `Errors detected in schema`. That message doesn't block saving, and it can appear simply because the editor's schema hasn't caught up with the latest Claude Code release. First confirm that the flagged text is documented and isn't a repeated key. Then click **Save with errors**, and Claude Code will validate the settings at load time.